**`is_error`: the single field that separates failure from success**

In the Claude API, `is_error` is the only structural difference between a `tool_result` block for a failed tool and one for a successful tool. Both keep `"type": "tool_result"`. Both carry a `tool_use_id` equal to the `id` of the `tool_use` block in which Claude requested the call. Both have `content`, which holds the error text in the failed case. The Python dictionaries below show the pair.

```python
ok = {
    "type": "tool_result",
    "tool_use_id": block.id,
    "content": json.dumps(result),
}
failed = {
    "type": "tool_result",
    "tool_use_id": block.id,
    "content": str(exc),
    "is_error": True,
}
```